**Letting staff sign in with their work login**

An IT administrator at a publishing house wants editors to reach Claude with the company credentials they already use. He tries to set this up straight away and can't get started.

The feature he wants is single sign-on (SSO), which Claude Enterprise supports through SAML 2.0 and OIDC (OpenID Connect). What's blocking him is domain verification: SSO can't be configured until the organization's domain is verified. The sequence runs as follows:

1. **Verify the domain.** SSO configuration depends on this step.
2. **Test SSO.** Configure it with a small pilot group, such as a handful of editors, before rolling it out broadly.
3. **Enforce SSO.** After the configuration is validated, require SSO for all access.

Enforcement comes last, after the pilot group has shown that the setup works.